**Where keys belong on a Mac with two managed profiles**

A Mac may carry both a machine-level and a user-level mobile device management (MDM) profile for Claude Desktop on third-party (3P). In that case all keys should go in the machine one, which the app reads from `/Library/Managed Preferences/com.anthropic.claudefordesktop.plist`. The user-level counterpart is `/Library/Managed Preferences/<user>/com.anthropic.claudefordesktop.plist`. Settings that are local instead of managed are kept elsewhere on macOS, in the directory `~/Library/Application Support/Claude-3p/configLibrary/`.